A product manager insists that the headline "50% faster than [competitor]" is safe because engineering has a speed test saved somewhere. The marketing-claims-review skill, from the `product-legal` plugin in Anthropic's claude-for-legal repository, does not treat the mere existence of evidence as enough. It tells Claude to identify what substantiation the specific claim requires: who measured it, when, the sample size, and whether the basis is apples-to-apples. The question is not just whether some substantiation exists on file.

Because this headline measures the product against a rival, a second instruction applies: implied claims and comparative claims are flagged for heightened scrutiny. The skill also tells Claude to verify currency, meaning that the standard applied is the one now in force, and it notes that endorsement and review guides have been updated recently and continue to evolve.